Yuki is adding a history screen to her robotics team's internal dashboard. It should show past Claude sessions twenty at a time, and her first draft loads everything and slices the list by hand.

`list_sessions()` in the Python Agent SDK paginates on its own. `limit` (default `None`) is the maximum number of sessions to return, and `offset` (default `0`) is the number to skip from the start of the sorted results. Results are sorted by `last_modified` descending, so the newest come first.

```python
from claude_agent_sdk import list_sessions

page_two = list_sessions(
    directory="/path/to/project",
    limit=20,
    offset=20,
    include_worktrees=False,
)
```

Her team also uses git worktrees, which are additional working directories of one repository. `include_worktrees` defaults to `True`, so when `directory` is inside a git repository, sessions from all worktree paths are included. She passes `False` to turn that off.